**Q: I'm a marketer, not a lawyer. I figured the marketing-claims-review skill would give me a green light to publish as long as the copy checks out. True?**

Not without an added step. The skill, in the product-legal plugin of Anthropic's claude-for-legal repository, gives a "Ready to ship" verdict of Yes, With changes below, or No — rewrite needed. When the configured role is Non-lawyer, Claude is told to ask whether you have reviewed the copy with an attorney and to withhold "Ready to ship: Yes" until you give an explicit yes. The skill's reasoning is that approving a marketing claim for publication is a legal act.

If you answer no, you get a one-page brief to take to an attorney. The other two verdicts are review calls, not approvals, so they need no gate.